**Routing routine tickets to lower-priced models**

An IT help desk sends everything to Claude Mythos 5 ($10 input / $50 output per million tokens), including password questions. The developer wants cheaper tiers without shrinking prompts.

Three Claude models keep the same 1M-token context window and 128K maximum output:

| Model | Input / output per million tokens | Thinking | Knowledge cutoff |
| :-- | :-- | :-- | :-- |
| Claude Opus 5.6 | $4 / $20 | Adaptive, always on | October 2026 |
| Claude Sonnet 5.6 | $2 / $10 | Adaptive, always on | October 2026 |
| Claude Haiku 5.5 | From $0.10 / $0.50 | Adaptive | June 2026 |

Adaptive thinking means the model decides how much to think, steered by the effort parameter. The defaults differ: all three use `medium` on the Claude API, whereas Claude Mythos 5 uses `high`. A rerouted request that leaves effort unset will therefore run at `medium`.